`__dirname` and `__filename` are undefined in ES modules (ESM). TypeScript code that reads a local file to send to the Claude API fails at runtime if it uses them, with the error `ReferenceError: __dirname is not defined`. For this reason `path.join(__dirname, ...)` should never be written in an ESM `.ts` file; a bare relative path or `import.meta.url` serves instead.

```typescript
// Throws ReferenceError in an ESM .ts file
const file = path.join(__dirname, "sample.png");
```